Calls in progress on a Claude Enterprise MCP tunnel end if something on the network path closes the tunnel client connection carrying them. A duration cap or size cap on an egress proxy could do that, so request that neither be applied to the tunnel client. The same request should permit the stack's connections to Anthropic, which are the only ones that travel through a forward proxy.